**Authentication options for an MCP server used with Claude**

An MCP (Model Context Protocol) server has three ways to let Claude in:

- **OAuth 2.0**, where each user signs in with their own account.
- **A static credential**, which Claude sends as a request header on every call.
- **No authentication** at all.

Some of the supported authentication types aren't self-serve, and a developer has to contact Anthropic to use them.